"No exception means success" is the rule in a wholesale bakery's overnight production planner: when the loop over the agent's events exits, the job is marked complete. Some mornings the bakers find a plan that stops partway through.

With Claude Managed Agents, the server can end a quiet event stream with no error, so a loop that simply runs out says nothing about the turn. Only two events justify stopping: `session.status_terminated`, or `session.status_idle` with a `stop_reason.type` other than `requires_action`.

The planner should record whether it left the loop through one of those two. If the stream threw or ended first, it reruns the reconnect routine. In the TypeScript SDK that means opening `client.beta.sessions.events.stream(session.id)`, reading `client.beta.sessions.events.list(session.id)` for the history, and then tailing the stream while deduping on event ID. This repeats each time the stream stops early.